`prompts/03-stress-test.md` in Anthropic's Claude Code Migration Kit has five placeholders to fill in before use: `[3]`, which is the number of files to test, `[target language]`, `[target formatter]`, `[implementer model]` and `[reviewer model]`. The values for `[implementer model]` and `[reviewer model]` are taken from the Model plan that was signed off at the migration's feasibility gate.